The Compliance API gives a Claude Enterprise organization access to Claude Code (local mode) and Cowork (local mode) sessions, meaning sessions run on a member's own computer, when the HIPAA configuration is applied and the Compliance API is turned on for that organization. Anthropic's Business Associate Agreement (BAA) covers this access. Sessions can be read for up to 30 days. Claude Code sessions are not captured while the organization has zero data retention (ZDR) for Claude Code.